A conversation with Claude that stays out of both chat history and Claude's memory is called an incognito chat. Being absent from the history list is a separate matter from retention: the default retention period for these temporary conversations is 30 days. That period can be longer when the user's organization has set custom data retention, an option available for Enterprise plans. A user who no longer sees the conversation should therefore not assume it has already been removed.